A student building his first Windows video app wants a participant's picture to appear in his own window without decoding frames himself. He also keeps meeting an unfamiliar list type in return values.

In the Zoom Video SDK for Windows, `IZoomVideoSDKCanvas` is the video/share canvas. With it the SDK renders directly to a window handle, with no YUV conversion needed:

```cpp
IZoomVideoSDKCanvas* canvas = user->GetVideoCanvas();
canvas->subscribeWithView(hwnd, ZoomVideoSDKVideoAspect_PanAndScan, ZoomVideoSDKResolution_Auto);
```

The list type is `IVideoSDKVector`, the SDK's vector collection utility class. For example, `getRemoteUsers()` on the session returns `IVideoSDKVector<IZoomVideoSDKUser*>*`.

The Windows API reference in the partner-built Zoom plugin, in Anthropic's knowledge-work-plugins repository, places two more classes beside the canvas under Canvas & Actions: `IZoomVideoSDKShareAction`, a share action, and `IMonitorListBuilder`, a monitor list builder.